**Briefing for buyers: purchasing Serval through Claude Marketplace**

*The product.* Serval describes itself as an AI-native service management platform. It is powered by Claude, and it uses AI agents built for IT and enterprise service teams to resolve employee requests automatically.

*Fit with current tools.* The listing says that Serval can either replace or extend an organization's ITSM (IT service management) system. A team can manage requests, incidents, problems, changes, and assets inside Serval, or it can sync bi-directionally with the system it already runs.

*Purchase route.* Serval is available through Claude Marketplace. An organization that is eligible can put a portion of its Anthropic commitment toward the purchase. Two limits sit in that sentence: eligibility is a condition, and the amount is a portion of the commitment. The listing invites organizations to contact the team to find the right path.

*Terms accepted.* Four actions count as agreement under the listing: purchasing, deploying, accessing, or using the product. Any of them means agreeing to comply with the provider's terms of service and with the terms of any applicable open source software licenses bundled with the product.

*Who stands behind the description.* Providers are responsible for their product descriptions and product content. The listing states: "Anthropic does not warrant provider content is accurate, complete, or error-free." The capabilities summarized in this briefing are therefore Serval's claims about its own product.